**The model plan in the Claude Code Migration Kit**

The model plan in Anthropic's Claude Code Migration Kit, which fixes the model tiers a migration uses, is the human's decision. It is made at the feasibility gate, in the Model plan section of prompt 00, and it binds every later prompt. Prompts 01 through 06 take the chosen tiers as explicit placeholders:

```
[model]
```

The kit's CLAUDE.md calls running subagents on an untriggered default a process violation, to be logged in the Deviation log section of RULEBOOK.md.